**Which process sends data to the collector**

Spans, metrics, and log events that reach your OpenTelemetry collector from a Claude Agent SDK application are sent by a child process, not by the SDK library. That child is the Claude Code CLI, which the SDK runs and communicates with through a local pipe. The SDK's part in telemetry is handing configuration to the CLI. All instrumentation lives in the CLI, and its export goes directly to the collector.